**Q: What fields do I get back for each service account when I list them with the Anthropic Terraform provider?**

The `anthropic_service_accounts` data source returns a list called `items`, and each entry in it has ten attributes. All ten are read-only and of type String:

- Identity and role: `id`, `name`, `description`, `organization_role`
- Creation: `created_at`, `created_by_actor_id`
- Last update: `updated_at`, `updated_by_actor_id`
- Archiving: `archived_at`, `archived_by_actor_id`

The timestamp attributes such as `created_at` are Strings like the rest. The three attributes ending in `_by_actor_id` hold the tagged ID of the actor that created, last updated or archived the service account.